`setup.enabled`, `external.tunnelTokenSecretName`, `external.serverCertSecretName`, `gateway.config.tunnel_domain` and `gateway.config.routes` are the keys to set for a manually provisioned install of Anthropic's MCP tunnel Helm chart, version 2.1.0 (Claude Platform research preview). They disable the setup component, name the two credential Secrets, give the tunnel's domain and map routes to upstream MCP servers. Edit them in the default file produced by `helm show values oci://us-docker.pkg.dev/anthropic-public-registry/charts/mcp-tunnel --version 2.1.0 > values.yaml`.

```yaml
setup:
  enabled: false

external:
  tunnelTokenSecretName: mcp-tunnel-token
  serverCertSecretName: mcp-tunnel-cert

gateway:
  config:
    tunnel_domain: YOUR_TUNNEL_DOMAIN_HERE
    routes:
      docs: http://docs-mcp.internal:8080
```